**Decision guide: is "Claude Code for State and Local Governments" the session to watch?**

Anthropic offers this webinar on demand. It is a recording of a live, demo-first session about Claude Code, Anthropic's agentic coding tool. The questions below match its content to a viewer's needs.

**Is your team in its scope?** The session is about IT and digital services teams in state, local and education (SLED) organizations. It covers how they use Claude Code to understand legacy systems, change them safely, and release new services for constituents, which Anthropic says can happen "in days instead of quarters."

**Does your work fall into one of its areas?** The webinar names four places where the tool fits state and local engineering: legacy comprehension and documentation, test generation, safe targeted changes, and new-service delivery.

**Do you want to see the tool at work?** The middle of the session is a two-part demo on a real benefits app, covering a policy change and a modernization assessment. Before it comes a short overview of Claude Code and of how state and local governments deploy it against real use cases. After it comes an audience Q&A.

**Are you trying to move past a pilot?** Claude Code runs in the developer's terminal and works directly on the repository open there. The webinar calls this terminal-based, repo-local deployment and discusses how it can help agencies scale beyond pilots.

**Are you new to the tool?** How to get started is one of the session's stated topics.